**The SSH policy check in Claude Desktop looks for "deny and ask rules." Which of my settings create those?**

The policy check in Claude Desktop 3.6556.1 or later asks Claude Code on the SSH host whether it lists the deny and ask rules sent with your policy as managed policy. Settings that generate such rules include `builtinToolPolicy` entries with any value other than `allow`, scoped `disabledBuiltinTools` entries such as `Bash(curl *)`, read-only folders, and `toolPolicy` entries of a managed MCP server that are set to `blocked` or `ask`. A policy with no deny or ask rule produces no warning or event unless Claude Code itself reports that it left the policy out.